**Polyglot shop: Rust, PHP, some C#. What's the method in each SDK for enumerating a Claude Managed Agents session's resources?**

All of them wrap one beta endpoint, `GET /v1/sessions/{session_id}/resources`, which returns the resources on a session, such as mounted files. The spellings are:

- Java and Rust: `client.beta().sessions().resources().list()`
- PHP: `$client->beta->sessions->resources->list()`
- Go and C#: `client.Beta.Sessions.Resources.List()`
- Python, TypeScript and Ruby: `client.beta.sessions.resources.list()`
- CLI: `ant beta:sessions:resources list`

Every resource in the result carries an `id` (`ID` in C# and Go), which is the value you need later if you delete it from the session. A Python call looks like this:

```python
listed = client.beta.sessions.resources.list(session.id)
for entry in listed.data:
    print(entry.id, entry.type)
```